**How Doppel prepares real cases for its evals**

Doppel's phishing defenses are graded by evals, which are tests built from labeled examples. Anthropic's case study of Doppel describes the practices that govern how real emails get into those tests and into training sets.

1. **Exclude sensitive categories.** An email that touches a sensitive category, such as health information or anything about children, is dropped.
2. **Redact what is kept.** Before a real case enters an eval or training set, a redaction step removes the recipient and other personal details.
3. **Have analysts label the hard cases.** Automation has taken Doppel's analysts off the job of moving alerts through queues. Labeling the difficult cases that become evals is now part of their work, alongside investigations, red-team exercises and threat intelligence reports for customers.
4. **Bar provider training by contract.** Under Doppel's customer agreement, no third-party AI provider may train on customer data. Doppel's own agreements with those providers forbid it as well.

Doppel also holds SOC 2 Type II certification and ISO 27001, 27701 and 42001 certifications.

The company's Head of Applied Cyber explained why evals get this attention, saying that Doppel learned to invest in measuring performance as much as in the agent itself. The executive named three priorities: "Building evaluations early, making sure they reflect real customer value, and making sure there is a feedback loop from the real world is important." In that executive's view, "This foundation provides the confidence to move faster as the models get better."